**I've decorated my functions with `@beta_tool`. How do I run them with Claude and print the answer?**

Call the beta tool runner in the Anthropic Python SDK, which runs the tool-calling loop for you. Put the decorated functions themselves in `tools`, and chain `.until_done()`, which runs the loop to the end and returns the final message. Assuming `create_calendar_event` and `list_calendar_events` are your `@beta_tool` functions:

```python
import anthropic

client = anthropic.Anthropic()

final_message = client.beta.messages.tool_runner(
    model="claude-opus-5-6",
    max_tokens=1024,
    tools=[create_calendar_event, list_calendar_events],
    messages=[{"role": "user", "content": "Check what I have on Monday, March 30, 2026."}],
).until_done()

for block in final_message.content:
    if block.type == "text":
        print(block.text)
```

The reply text lives in the blocks of `final_message.content` whose `type` is `"text"`.